Two beta headers, `managed-agents-2026-04-01` and `agent-memory-2026-07-22`, divide the endpoints of Claude Managed Agents, the beta product that runs an agent loop on Anthropic's orchestration layer with a container per session. The second header belongs to memory store endpoints, where it replaces the first. The first covers every other Managed Agents feature, including agents, environments, sessions and vaults. On a memory store request the headers are mutually exclusive: sending both returns HTTP 400.